**Q: Who deals with tax on Claude usage bought through a marketplace, Anthropic or the cloud side? I'd guessed Anthropic folds it into the metered amount.**

The marketplace handles it. Metering in Claude Consumption Units (CCUs), the $0.01 USD unit in which this usage is invoiced, is pre-tax, so the quantity Anthropic reports has no tax folded in.

Which marketplace is responsible depends on the platform. AWS Marketplace handles tax for Claude Platform on AWS, and Azure Marketplace handles tax for Claude in Microsoft Foundry.

When you reconcile, treat the CCU count as the pre-tax figure. For example, 25,000 metered CCUs correspond to $250 USD of fees before tax on either platform.